**Q: Going by the name, Contact Manager for GoHighLevel only handles contacts, right?**

That isn't what MakeBox AI's listing says. According to the listing in the Claude marketplace, Contact Manager for GoHighLevel gives you all MakeBox tools for GoHighLevel, "not only contacts". MakeBox AI puts the total at more than 700 actions. The areas it names are conversations, calendars, deals, workflows, invoices, emails, social posts and AI agents, and it adds "and more", so that list isn't complete. Most of the plugin's skills deal with contacts, but by MakeBox AI's account the tools that come with the plugin reach into those other parts of GoHighLevel as well.